**Max number of files per transfer for a Claude connector?**

Ten in each direction, under the experimental MCP files extension (`io.modelcontextprotocol/files`), but going over has different results.

An upload, where Claude sends a user's files to your tool, can carry 10 files in one call. Claude Code sends up to 8. A call with more files never reaches your MCP server.

A download, where your tool returns files to Claude, can list 10 files in one result. If your tool lists more, Claude leaves out the rest. An export tool that lists 12 files in one result would therefore have two of them dropped.